Much of what reaches a legal team is routine yet still takes time to read closely. To free lawyers for the questions that need judgment, the first pass over an NDA, vendor agreement, or draft policy can go to Claude, which checks the document against the team's playbook positions. Each finding comes with the clause quoted, and a point with no matching text is reported as such. Deciding remains a lawyer's job, and so does choosing a position on anything the playbook leaves open.